Four questions help diagnose a Java class that the Claude Java SDK refuses as a structured outputs schema. Does the class declare any field or getter at all? Has Jackson's `@JsonIgnore` been applied to each `public` member? Are the members non-`public`, with none annotated `@JsonProperty`? Is a field typed as a `Map`, which results in an empty `"properties"` field? All four trace back to one requirement: a class must define at least one schema property, or a validation error occurs.